At a pharmacy-software company, a developer wants Enterprise Frontier Safeguards (EFS, in beta) for an internal Claude coding tool that never touches patient data. The company already has both a Business Associate Agreement (BAA) with Anthropic and Legacy Zero Data Retention (ZDR). The shortcut looks simple: declare the existing organization free of protected health information (PHI) and carry on, since on Claude Platform accepting the terms gives EFS access only to organizations that don't process PHI. A company with both a BAA and Legacy ZDR must not take that shortcut. It should use EFS in a new organization. It must not confirm that its current organization is free of PHI, either in the Verification Portal, Anthropic's site for applying to programs, or by telling its Anthropic account team.